Deleting a Claude Console account is done by deleting the Claude Console organization. A Console Admin carries out this action from Console settings. Its effect is not limited to the Admin who performs it: the deletion impacts all members of that Console organization. An Admin who opens Console settings to delete the account is therefore removing the organization that every other member also uses.